**Why this allow rule draws a warning**

```
Bash(PORT=* npm run dev)
```

The `*` in this Claude Code permission rule sits in the value of the variable `PORT`. Beginning with version 2.1.323, released on November 12, 2026, Claude Code flagged rules of that form when it started. The notice is the start-up warning for Bash allow rules with a `*` in a variable's value.